To give AI background about who they are, educators taking AI Fluency for K-12 Educators on Claude Academy write that background down in a brief form they can use again. They return to the same text across the course, adding to it as they work out what role they want AI to play in their teaching. The course calls this reusable piece a context document.